A 403 error is possible in the Claude Agent SDK or Claude Code when the conversation originated in a different organization. More generally, a developer who moves a Claude conversation to a new account, or from one cloud platform to another, should leave the history whole and keep sending all of it. Such a move behaves like a model switch under preserved thinking, the feature that decides which returned thinking blocks a model can use.